**Estimating how much sealed data our bucket will hold**

*Hi! New to this. We have one workspace on Claude Platform and another on Claude Models on Google Cloud (Anthropic managed), both with EFS. For planning, how many days of the unreadable encrypted stuff should I expect?*

That data is called Sealed Safety Data: prompts, responses, and model reasoning, encrypted in Anthropic's format. Under Enterprise Frontier Safeguards (EFS, in beta), it stays in your bucket for a limited number of days after you send the request. The name for that span is the retention period, and on both of your platforms its maximum is 28 days.

Leave some margin. With Amazon S3 on Claude Platform, old versions and some objects stay longer. With Google Cloud Storage, permanent removal comes at least a day after deletion.